**Timeline: one session through the commerce-agents Messages API runtime**

This timeline follows a reference agent from anthropics/commerce-agents, whose loop sits in each role's `runtime-messages-api` `orchestrator.py`. The rolling marker mentioned below is the cache breakpoint on the newest persisted message.

**Process start.** `ShoppingAgent.__init__` or `MerchantAgent.__init__` builds the static system text and `_tools`. This happens once per process.

**Start of each turn.** The role's `build_dynamic_context(...)` renders all per-request material, with the clock shown only to the hour by `context_clock`. `context_message(...)` turns it into a system-role message, and `stream_turn` appends it to `messages` after the user's message, once per turn. It stays there.

**First model call of the session.** No assistant message exists yet, and no rolling marker is set. A one-shot session would pay for the cache write and never read it, while a longer session loses nothing because the second call's marker covers those messages.

**Later calls.** `stream_turn` calls `build_request_messages(messages, rolling_breakpoint=...)` for each model call. The last persisted block is marked on the outgoing request only, which lets the next call take earlier rounds and their search payloads from cache.

**Capped last round.** Here `tool_choice` is `none`, and the marker is skipped again. Because `tool_choice` keys the messages span, no `auto` round would read an entry written now. On a model before 5.5, a first round forced by a grounding rule is skipped for the same reason. The system and tool spans still hit.

**End of the context window.** Earlier messages are never edited or dropped: models that sign their thinking blocks require this, and it keeps the messages span a cache read. A turn past the model's context window ends with a notice, `reply_notice` in `commerce_common/turn.py`.

Setting `rolling_conversation_cache` off removes the marker for debugging.